A graduate student in education technology is writing about why a company with a working product would add a large language model (LLM). She needs an example of a specific teaching gap that such a model helped address.

Amira Learning fits. According to Anthropic's case study, its AI reading tutor, Amira, excelled for years at teaching foundational word recognition skills. Opportunities remained to improve instruction and tutoring in comprehension, meaning understanding meaning, making inferences and connecting ideas, and in knowledge building through reading.

Ran Liu, Chief AI Scientist at Amira, described the turning point: "When LLMs emerged, we saw an opportunity to expand our AI capabilities to teach reading comprehension in a dynamic and natural way, just like an expert human tutor would." Amira went on to use Claude to power comprehension dialogues about passages that students have read.